Ask Aya, the National Domestic Workers Alliance's AI support tool built on Claude, is backed by people. Laura Liibbe, senior director of product at NDWA, told Anthropic that the organization has a fully staffed worker experience team. When someone reaches a point in a high-stakes situation, she said, Ask Aya can say in the chat, ‘this is a referral, but also contact our team for 1:1 help.’ NDWA then connects with the individuals based on those referrals.